**Closing an async stream early in the Anthropic Java SDK**

An async stream or pager in the Anthropic Java SDK used to continue to its end even after its completion future was canceled. Since version 3.19.0, dated 2026-12-09, that cancellation closes the `AsyncStreamResponse` or `AutoPagerAsync`; the future in question is the one from `onCompleteFuture()`. The release also covered handlers of streams that are shut early. If an `AsyncStreamResponse` is closed while its response has not arrived, the handler is notified through `onComplete`.